**Why Claude's file edits can be restored**

Every prompt that starts a turn in Claude Code leaves a restore point behind it, and the files Claude edits are snapshotted so they can be brought back. These restore points are called checkpoints. Their coverage depends on how a file was changed. If a Bash command altered a file that Claude had not yet touched with its file editing tools in that conversation, rewinding leaves the command's changes in place.